A team behind a language-tutoring app connected an Amazon S3 bucket to Claude Platform some time ago. They now want transcripts of tutoring sessions delivered there as well, and they aren't sure the existing bucket qualifies.

The names of the bucket's IAM roles answer the question. In Enterprise Frontier Safeguards (EFS, in beta), customer-owned storage keeps a workspace's data in a bucket in your cloud account, and Anthropic reaches that bucket through roles that you create. On Claude Platform, the naming pattern decides eligibility:

* Roles whose names begin with `anthropic-efs-<RoleDigest>-` belong to a bucket that can receive Transcripts and Safety Cases.
* Roles with fixed names, for example `anthropic-efs-ingest`, belong to a bucket that can't.

If the team finds fixed names, they need to change to a new bucket. They then pick that new bucket under both storage settings, **Safety Case and Transcript storage** and **Sealed Safety Data storage**.